Two contractors at a small game studio compare notes over lunch. Both use Claude Code with API billing, yet Ravi's spend is several times Noor's. Noor works in one small tools repository, while Ravi keeps multiple instances open on the engine codebase and also runs automation.

Nothing is necessarily misconfigured. Claude Code charges by API token consumption, so cost follows the tokens used, and per-developer costs vary widely. The factors to compare are model selection, codebase size, and usage patterns such as running multiple instances or automation. Ravi differs from Noor on at least two of them.

Each can run `/usage` at the Claude Code prompt to see the current session's token usage by model. If the studio wants to compare this with a subscription, pricing for the Pro, Max, Ultra, Team and Enterprise plans is published at claude.com/pricing.